`tscc_historical_pricing_summaries` provides the historical yield context in the LSEG Financial Analytics Plugin's `/macro-rates` command. The command tells Claude to call it for the benchmark yield RIC, the code that identifies the instrument, over the user's timeframe, which defaults to 3Y. Claude then assesses two things: where current yields sit in their historical range, and the direction of the trend.